After one long run, a conference-planning agent's notes on venues look different, and the developer wants to see only what that run changed. Her script currently prints the whole history, and she scrolls through it.

In Claude Managed Agents (beta), the notes live in a memory store, and each change to a stored text document is captured as an immutable memory version. ListMemoryVersions returns those versions newest-first and accepts six filters: `memory_id`, `operation`, `session_id`, `api_key_id`, `created_at_gte` and `created_at_lte`. For her question, `session_id` is the right one:

```http
GET /v1/memory_stores/{memory_store_id}/memory_versions?session_id={session_id}
x-api-key: <key>
anthropic-version: 2026-10-21
anthropic-beta: agent-memory-2026-07-22
```

To follow one document she would filter on `memory_id`, and the two `created_at` filters bound a time window. Memory store endpoints return a 400 if the `managed-agents-2026-04-01` header is sent alongside `agent-memory-2026-07-22`.